**If I run `/lbo` from Anthropic's financial-analysis plugin with nothing after it, Claude is supposed to ask me which company, right?**

Right. The `/lbo` command in the anthropics/financial-services repository, which builds a leveraged buyout model, instructs Claude to handle both cases. Its frontmatter carries this hint for the argument, the text typed after the command name:

```yaml
argument-hint: "[company name or deal details]"
```

The instruction in the body of the command file is:

```markdown
If a company name is provided as an argument, use it. Otherwise ask the user for the target company and deal parameters.
```

When you supply a company name, Claude is told to use it. Without one, the command directs Claude to ask you for two things, the target company and the deal parameters.